The `ant` CLI, when set up for Claude Models on Google Cloud (Anthropic managed), can stop with an error because of other credential settings. For example, it stops if only some of Anthropic's federation variables (such as `ANTHROPIC_FEDERATION_RULE_ID`) are set, or if the profile named by `--profile` or `ANTHROPIC_PROFILE` doesn't exist. When more than one credential is set, the CLI prints a note naming the one it uses.